MaestrIA, the home repair diagnostics app that won the "Keep Thinking" Prize at Anthropic's Built with Opus 4.7 Claude Code hackathon, has as its technical heart a JSON file injected into every diagnosis. The file holds 17 diagnostic rules, 7 native Chilote woods, 16 terms of local trade dialect, 19 benchmark prices and 9 common mistakes of the craft. Benjamin Torralbo distilled all of it from hours of interviews with his father, a certified Maestro Mayor carpenter in Chiloé, Chile.